Every `workflow_run.phase_started` in Claude Managed Agents (beta) has a promised counterpart, `workflow_run.phase_ended`. When a dynamic workflow run ends while a phase is open, the order is fixed too: the phase's end event precedes the run's `workflow_run.status_ended`. Delivery changes after the session is archived. From then on the stream carries neither of those two events, and a client obtains them by listing the session's events.